"Opt-in" labels one paragraph in the description of `Workflow`, the custom tool that fans work out to parallel agents in Anthropic's Python orchestration mode example for the Claude API (`claude-opus-5-6`). The paragraph permits use under exactly two conditions: the user explicitly asks for a workflow, or a system message confirms that orchestration mode is on. The example delivers that confirmation as a mid-conversation system message, a feature whose support depends on the model and platform.

```python
"Opt-in: only use this tool when the user explicitly asks for a workflow, or when a "
"system message confirms that orchestration mode is on.\n\n"
```